Hamid is writing a small command-line tool that prints a Linear task and starts a git branch for it. He needs to know which pieces of the task to request and what format they come in.

The linear-api skill's reference in Anthropic's claude-tag-plugins repository annotates several fields on the Linear GraphQL API's `Issue` type. `description` holds Markdown, while `descriptionState` is ProseMirror. `branchName` is the suggested git branch. `priority` is a number from 0 to 4, and `priorityLabel` is listed beside it. `relations` covers blocks, blockedBy, related and duplicate links.

Hamid prints the Markdown and uses the suggested name for his branch:

```graphql
issue(id: "ENG-123") { title description branchName priority }
```